**Finding one model in a long Claude Code model list**

Priya, a data engineer, works at a company whose Claude Code setup offers several dozen models. Whenever she wants to switch, she scrolls up and down looking for an entry whose ID she half remembers from a config file.

The `/model` command in Claude Code has a search box for this. Claude Code 2.1.334 (December 1, 2026) added it, and it appears when the list has more than 25 models. The search matches both model names and model IDs, so Priya can type a piece of either one. To use the `s` key or the number keys while the search box is shown, she presses ↓ first.

If no search box appears, she can check whether her list really exceeds 25 models and run `claude --version` to see her installed version.